Claude Code's security approval dialog lists settings that run executables supplied by an administrator. A corporate launcher is such an executable, since Claude Code runs it for the processes it starts from its own binary. An organization that sends the launcher's path through remote managed settings as a named key will see that key among the dialog's entries. The key is `processWrapper`, which Claude Code supports from v2.1.210 as the equivalent of `CLAUDE_CODE_PROCESS_WRAPPER`.